At a dairy processor, two tool servers run as pods beside the Claude connection in one Kubernetes namespace, with outbound traffic restricted. A third server, for tanker collections, is joining, and the developer's change adds only the line mapping its name to its address.

A second value is needed. When the egress policy of the Claude Enterprise MCP (Model Context Protocol) tunnel's Helm chart is on, a newly routed server also goes in `networkPolicy.egress.mcpServers`. This value sits at the top level of the chart values, unlike the route under `gateway.config.routes`.

Look at the list before editing. While it's empty, a default rule allows all pods in the release's namespace, and the first entry ends that rule. The dairy's list is empty, so the developer enters all three servers: tanker collections plus the two that were relying on the default.